**Q: A customer's requests carry their user profile ID, yet our EFS workspace still returns 400 `storage_not_approved`. What do I check next?**

Check two features on the customer's Enterprise Frontier Safeguards (EFS) approval: `storage` and `human_review_exemption`. On Claude Platform, an `inactive` feature can cause these 400 approval errors in a workspace with EFS on.

Give it a few minutes. If either one still reads `inactive`, apply the inactive-feature fix, which begins by asking whether you marked the customer while you had only the zero data retention (ZDR) terms. Such a mark leaves `storage` at `inactive`.

If both features read `active` and requests are still refused a few minutes later, ask your Anthropic account team.